Saving partway through assigning SCIM groups to roles can cost people their place in a Claude Enterprise organization. A member whom no role group mapping covers gets removed, and with seat tier mapping turned on, the same happens to anyone outside every seat tier group mapping. Admins should complete the assignment of every group first and save afterward, since these removals come from an incomplete group mapping.